**Once my plugin command names a skill, should it say anything else about that skill?**

The skill-integration example in the plugin-dev command-development skill for Claude Code does. Its command, `commands/document-api.md`, names the api-documentation-standards skill and then spells out what that skill supplies before giving the final instruction:

```markdown
The skill provides:
- Standard documentation templates
- API documentation best practices
- Common patterns for this codebase
- Quality validation criteria

Generate production-ready API documentation.
```

Four key features are listed for this example: it invokes the plugin skill by name, it documents the skill's purpose, it sets clear expectations, and it leverages the skill's knowledge. The "The skill provides" list is where the command describes the templates, best practices, codebase patterns and quality criteria that the skill brings.